**No more pasting console errors**

A dashboard that Mei maintains renders blank for a moment and then breaks. Her routine is to open the browser's console, copy the red lines, and paste them into Claude Code, once per reload.

With Chrome connected through the Claude in Chrome extension, Claude Code reads the browser's console messages itself and can filter them for specific patterns or error types. Mei launches `claude --chrome` and asks:

```text
Open the dashboard page and check the console for any errors when
the page loads.
```

The wording matters because logs can be verbose. Mei should tell Claude what patterns to look for, such as errors at page load, rather than request all console output. Claude shares her browser's login state, so it can reach the dashboard if she is already signed in. At a login page or CAPTCHA, it pauses and asks her to handle it.